YouTube cookies on anthropic.com and claude.com belong to Anthropic's necessary category, so they cannot be refused. `__Secure-YEC` and `__Secure-YENID` each last 13 months. `__Secure-ROLLOUT_TOKEN`, `__Secure-YNID`, `VISITOR_INFO1_LIVE` and `VISITOR_PRIVACY_METADATA` each last 6 months. `YSC` lasts for the session. These seven are third-party cookies, with YouTube as the party that sets them.